# Design note: a file-processing service on the Files API and the code execution tool

**Goal.** Users submit a data file, and the service returns Claude's written findings along with any plots. It relies on two Anthropic API features: the Files API, for uploading files and referring to them by ID, and the code execution tool, which lets Claude run Python in an isolated Docker container.

**Flow.**

1. The service uploads the data file, such as a CSV, with the Files API. This is its own API call, separate from the message.
2. The upload returns a file metadata object, and the service keeps the unique file ID from it. Subsequent messages use that ID and leave out the raw file data.
3. The user message includes a container upload block with the file ID and asks Claude to analyze the data.
4. Claude writes code to process the file and executes it.
5. Outputs that Claude generates, such as plots, are downloaded.

**Why upload first.** Users often ask follow-up questions about the same dataset, and some datasets are big. Repeated references and larger files are the cases where the Files API helps most.

**Iteration.** The design allows for step 4 to repeat. Claude may run code several times in a single response or conversation, extending its analysis each time, and it interprets the captured results when composing its final answer. The service therefore expects any number of code-and-result cycles.

**Room to grow.** The same pairing of features reaches past data analysis. Later versions could add image manipulation, document parsing and transformation, mathematical modeling, or custom-formatted report generation.